Simpson's Paradox, as described in the statistical-analysis skill of Anthropic's Data Analyst plugin, is the reversal of a trend seen in aggregated data once that data is segmented. In the skill's example, overall conversion goes up while conversion goes down in every segment, because the mix shifted toward a higher-converting segment. Claude is told to always check whether a conclusion holds across key segments.